Some projects need only Zoom-managed recording assets, such as MP4, M4A or transcript files, collected once the meeting is over. That goal relies on cloud recording settings at the meeting or account level, a `recording.completed` webhook and the recordings download API, using the `zoom-webhooks` and `zoom-rest-api` skills. The Meeting SDK Bot (Linux) guide in the Zoom plugin for Claude refers to this as the cloud-recording path.